At a property management firm, Claude never worked in employees' Chrome browsers, and the administrator, Henrik, took that as a handy side effect of setting `isLocalDevMcpEnabled` to `false`. After the January update, a leasing agent tells him that it runs there.

The side effect ended with Claude Desktop v20.24353.0 (2027-01-05). Among its third-party (3P) changes, Claude in Chrome with the Enterprise Admin Console began to run also where `isLocalDevMcpEnabled` is `false`. Henrik's firm uses the console, so the change applied to it.

If he is happy for agents to use Claude in Chrome, he has nothing to do. To keep it off, he turns off Claude in Chrome in the Enterprise Admin Console, because `isLocalDevMcpEnabled` no longer holds it back.